**I'm new to this. My MCP server has no OAuth at all, it just checks for an API key. Can people still add it to Claude?**

Yes. Remote MCP servers that authenticate with a fixed credential, such as an API key or token, work with Claude custom connectors through request header authentication. The name of this authentication type is `static_headers`. The person who adds your server as a custom connector enters the key or bearer token once, and from then on Claude sends it in a request header on every call to your server. Nobody goes through an OAuth sign-in with this type, so choose OAuth 2.0 instead if each user should sign in to your service with their own account.